An administrator who configures Claude Code's OpenTelemetry export through managed settings may ask whether the Claude Desktop app picks that configuration up. The answer turns on which managed settings sources reach each kind of Desktop session, since those are the sources that get read. The Desktop sessions that behave this way are the ones in the Code tab.